# Review comments on a draft discussion paper for MCP's FSIG

A participant drafted a four-part paper for the Financial Services Interest Group (FSIG), an Interest Group in the Model Context Protocol (MCP) community. A reviewer checked each part against the group's scope.

**Part 1: "Reviewing an action after an MCP tool call."**
Keep it. This is auditability and operational control, where FSIG identifies what a financial institution must know about a tool call to review an action or investigate an incident. Listing the needed information is the right focus.

**Part 2: "Tracing returned figures and handling restricted results."**
Keep it, but split it in two. Tracing financial data returned through MCP to its origin, and preserving citations when a client presents that data, is the data lineage and citation topic. The information a client needs when a tool result carries data under usage or redistribution restrictions is the data handling topic. FSIG covers both.

**Part 3: "Redesigning OAuth scopes and client registration."**
Move it. Authorization protocol mechanics are the Authorization Interest Group's territory, and that includes OAuth flows, scopes, client registration and token handling. The paragraphs on identity and access control for sensitive financial data are different: that subject sits at the boundary between the two groups.

**Part 4: "Our costs, margins and target segments."**
Delete it. The MCP Antitrust Policy puts competitively sensitive or non-public business information outside FSIG. Pricing, costs, margins, customer lists, market segmentation and competitive strategy are all excluded, so the appendix naming customers has to go as well.